`user_usage_report` and `user_cost_report`, together with `usage_report` and `cost_report`, are Claude Enterprise reports found under `/v1/organizations/analytics/`, and all four are legacy. Their limits match those of the beta Usage and Cost Analytics endpoints: the earliest date is 2026-01-01, the lookback is 456 days, and data is delayed by 4 to 24 hours. They therefore offer no help with same-day reads or with dates before 2026.